Eleven tool names cover listing records from the Trussi roofing CRM in a Claude chat. Four of them name project material: `trussi_list_project_activity`, `trussi_list_project_comments`, `trussi_list_project_files` and `trussi_list_project_supplements`. The other seven are `trussi_list_customers`, `trussi_list_locations`, `trussi_list_calendar_events`, `trussi_list_production_orders`, `trussi_list_job_catalog`, `trussi_list_company_documents` and `trussi_list_dead_lead_reasons`. This set makes up the list tools shown in the Claude marketplace listing for the Trussi AI plugin.